**Q: This is driving me up the wall. I'm reading back through Claude Code's output with NVDA, and it keeps yanking me down to the prompt. Is Claude Code's screen reader mode broken?**

It's working as designed. Your screen reader is following the terminal cursor, and Claude Code moves that cursor back to the prompt each time it writes new text. To keep your place while reading earlier output, stop the screen reader from following the terminal cursor. In NVDA, press `NVDA+6`, which stops the review cursor from tracking the terminal cursor. When you want following back on, press `NVDA+6` a second time.